**I'm building my first MCP server and would love my tools to show up with little pictures next to them in apps. Do I have to invent my own convention for that?**

No. The Model Context Protocol (specification version 2026-07-28) has a standard property for this called `icons`. Servers use it to expose visual identifiers for their tools, and also for their resources, their prompts and the implementation itself. The purpose is to give a client's user interface visual context and to help people discover what functionality is available. You supply the icons as an array of `Icon` objects, each pointing to an image through its `src` URI.